# Phrasebook: from a spoken requirement to Managed Agents settings

Stakeholders describe needs in sentences, and Claude Managed Agents (beta header `anthropic-beta: managed-agents-2026-04-01`) takes JSON. Four common sentences translate as follows.

**"Give it a cloud environment where package managers and MCP servers are allowed."** This is an environment, created with `POST /v1/environments`. In the command, `HEADERS` is a bash array of `-H` options holding the content type, the API key, the API version and the beta header.

```bash
curl -X POST https://api.anthropic.com/v1/environments "${HEADERS[@]}" \
  -d '{"name": "my-dev-env", "config": {"type": "cloud", "networking": {"type": "limited", "allow_package_managers": true, "allow_mcp_servers": true}}}'
```

**"It also has to reach api.example.com."** The networking type stays `limited`, and the host goes in an array at `config.networking.allowed_hosts`.

```json
{
  "name": "restricted-env",
  "config": {
    "type": "cloud",
    "networking": {
      "type": "limited",
      "allow_package_managers": true,
      "allow_mcp_servers": true,
      "allowed_hosts": ["api.example.com"]
    }
  }
}
```

**"Its job is to look things up online."** This sentence concerns the agent's tools. The `agent_toolset_20260401` toolset lists `web_fetch` and `web_search` in `configs`, each with an `enabled` flag, and a job described as needing the web justifies an entry such as `{"name": "web_search", "enabled": true}`. A vaguer sentence like "it should handle anything" does not: open-ended and general-purpose jobs leave both flags at `false`.

**"Use a different system prompt, but just for today's run."** This belongs in the session request. The session's `agent` field has an `agent_with_overrides` form that replaces the agent's `model`, `system` or `tools`, and the replacement lasts for that single session. The agent must still exist beforehand.